Plugins that people upload came under scanning in Claude Desktop v20.10192.0 on 2026-12-29. Five days before that, on 2026-12-24, v20.3155.1 had started letting users save certain skills with a caution: those that hold Office files, most kinds of programs, or most archive types other than .zip. Both changes belong to the same managed configuration key, `skillScanningEnabled`.